**Where demand intakes are saved**

Intake records for demand letters live in `~/.claude/plugins/config/claude-for-legal/litigation-legal/demand-letters/`, each one written to `[slug]/intake.md` inside that folder. The slug that names a demand follows the pattern `[type]-[counterparty-short]-[yyyy-mm]`, combining the kind of demand, an abbreviated counterparty and the year and month. It is checked against the folder to confirm that no other demand uses it. Naming, checking and writing are all handled by the `/demand-intake` skill of the litigation-legal plugin in Anthropic's claude-for-legal repository.